The office manager of a small architecture studio keeps a list of every add-on that the staff use, with a column for who built each one. A colleague has asked to install a Claude plugin that swaps names in documents for placeholders, and the manager needs to fill in the maker and note whether anyone has checked who that maker is.

The plugin is Deid, and its listing in the Claude plugin marketplace answers both points. It is made by roselabs, and its developer tier is Verified. According to the marketplace, Verified plugins come from developers whose identity Anthropic has verified, so the label describes a check on who the developer is. The manager can enter "roselabs" as the maker and "Verified" as the tier, and add that Deid requires the Deid application on a Mac.